**Domain errors and the term "Bundle Domain"**

Domain errors are what the Claude Tag API returns when a request to change a Bundle's domain entries is refused. The error messages use their own term for these entries, "Bundle Domains", as in `the Bundle Domain is read-only`. Status `400` applies to every domain error but one: `domain_already_exists` uses status `409`. The API is in beta, is restricted to Claude Enterprise organizations, and needs the header `anthropic-beta: experimental-claude-tag-2026-10-21`.